**Design note: why an EFS review session either works or removes**

A session of the review role in a customer-held Amazon S3 bucket for Enterprise Frontier Safeguards (EFS) on Claude Platform falls on one side of a single value, the source identity `anthropic-efs-review-removal`. A source identity is the purpose name set when a role is assumed. This note describes the review-only Terraform file. The customer runs only the one from the **Connect storage** dialog box.

**Working side.** Four statements use `StringNotEquals` on `aws:SourceIdentity` to shut out the removal value and nothing else:

| Statement | Action | Prefixes |
|---|---|---|
| `ReviewWritesCasesNamingTheKey` | `s3:PutObject` | `review-cases/*` |
| `ReviewCreatesSummariesAndNotices` | `s3:PutObject` | `review-summaries/*`, `review-notices/*` |
| `ReviewReadsCasesAndResponses` | `s3:GetObject` | `review-cases/*`, `review-responses/*` |
| `ReviewListsCasesAndResponses` | `s3:ListBucket` | `review-cases/*`, `review-responses/*` |

Both writes need SSE-KMS with the bucket key's ARN. Summaries and notices also need `If-None-Match`, and cases do not. The transcripts role takes the opposite approach: each of its S3 statements names one exact identity with `StringEquals`.

**Removal side.** Entry is restricted in the trust policy, which the transcripts role shares in form:

```hcl
{
  Sid       = "OnlyNamedRolesMayRemove"
  Effect    = "Deny"
  Principal = { AWS = "*" }
  Action    = "sts:AssumeRole"
  Condition = {
    ArnNotEquals = {
      "aws:PrincipalArn" = each.value.removal_callers
    }
    StringEquals = {
      "sts:SourceIdentity" = each.value.removal_identity
    }
  }
}
```

A caller that presents the role's removal identity is refused unless its ARN is one of the named removal callers.

**Neither side changes responses.** For this role, `review-responses/*` is read-only. No statement in the review policy writes there, deletes there or lists versions there, and a removal session cannot read or list it either.